A custom subagent in Claude Code is put to work by asking Claude to delegate to it by name. For a subagent called `code-improver`, the request could be:

```text
Use the code-improver agent to suggest improvements in this project
```

Claude hands the task over, and the transcript shows a tool call row with the subagent's name followed by a short task description, such as `code-improver(Suggest code improvements)`. If the subagent is new and Claude can't find it, restart Claude Code and try again.